# Troubleshooting claude:// links in the Claude mobile app

These entries cover links that use the `claude://` URL scheme to open Claude Code in the Claude app on iOS or Android.

**The link doesn't work at all.**
Check the account first. Links into the Code tab, whether to the session list, an existing session, or the new-session composer, require Claude Code access. Without it, none of them work.

**A session link opens the session list instead of the session.**
A link of the form `claude://code/{session-id}` opens an existing session by its ID. Landing on the list means the ID is unknown. Compare the ID in the link with that of the session you meant to open.

**The repository isn't pre-selected in the composer.**
On `claude://code/new`, the `repo` value is ignored when the repository isn't in the GitHub account connected by the person opening the link. Confirm too that the value is in `owner/name` format and URL-encoded, as in `repo=anthropics%2Fclaude-code`. Capitalization is not the cause, because the match is case-insensitive.

**The branch isn't pre-selected.**
`branch` requires `repo`. Make sure the link carries both.

**The session mode isn't the one requested.**
The `mode` parameter takes one of two values, `plan` or `code`. If the value is correct and the mode still isn't selected, that mode may not be available on the user's plan, in which case the app ignores the parameter.